**Besides the OAuth sign-in, what credentials will the `ant` CLI accept? I'm comparing choices for an automated pipeline.**

`ant`, Anthropic's command-line tool for the Claude API, has several alternatives to `ant auth login`, the command that runs a browser-based OAuth flow against the Claude Console and saves the credentials locally. The options include these three:

- An API key.
- Workload Identity Federation.
- Google Cloud credentials, which are for Claude Models on Google Cloud (Anthropic managed).

The third choice is tied to that offering, so consider it when the pipeline uses Claude Models on Google Cloud (Anthropic managed). If the pipeline's machines lack a browser, note that the CLI also provides for signing in on browserless hosts.